**Applying the change with your own server certificate (MCP tunnels)**

Applying the change is the last deployment step when you correct the domain or ID of a Claude Enterprise MCP tunnel that uses your own server certificate. For a cluster install, you apply it in the cluster. For Docker Compose, you apply it on each host whose `.env` or token changed, and you handle those hosts one at a time. The certificate check, any renewal and the fixes to added hosts come earlier. Research preview tunnels need release 3.0.0 or later.